A mock-interview trainer deletes its oldest messages whenever a session gets long, and candidates' early answers vanish with them. On-demand compaction (Claude API beta) can replace that trimming with a summary, triggered from the app's own loop.

After appending each reply, the loop sums input and output tokens, since the reply travels in the next request. If the sum exceeds a limit near the real input budget and more turns remain, it requests a summary using the same model and system prompt. In this Python SDK code, `LIMIT`, `more_turns`, `SYSTEM` and `history` are the app's variables:

```python
tokens = response.usage.input_tokens + response.usage.output_tokens
if tokens > LIMIT and more_turns:
    summary = client.beta.messages.create(
        model="claude-opus-5-6",
        max_tokens=16000,
        system=SYSTEM,
        betas=["compact-2026-09-04"],
        messages=history,
        compaction={"type": "summarize"},
    )
    if summary.stop_reason == "compaction":
        history = [{"role": "assistant", "content": summary.content}]
```

The stop reason is checked first, and the history is overwritten, never extended. Without a summary, the history stays and the loop retries after the following turn.